Quantitative and qualitative data may tell different stories, and picking one over the other is the response to avoid. The gap may exist because the two measured different populations, because what users say in a survey differs from what analytics shows them doing, or because the quantitative question missed what it was supposed to capture. Checking these three possibilities, reporting the conflict honestly and investigating further is what the synthesize-research skill in Anthropic's product-management plugin tells Claude to do, since it regards such disagreement as signal instead of error.